**Q: I'm new to the Informatica side of things. Am I right that the Informatica Data Exploration plugin for Claude is really a front end for one of Informatica's existing agents?**

Yes, that's correct. The Informatica Data Exploration MCP server, listed in the Claude marketplace, wraps Informatica's CLAIRE data-exploration agent, which the listing also calls the Claire discovery agent. The server exposes that agent's skills so other AI agents can call them. Those skills cover two kinds of exploration in Informatica's IDMC: looking at dataset content, and looking at mastered entities, the entities managed through MDM (master data management). When an agent uses the plugin to explore data, it is drawing on CLAIRE's discovery skills through the MCP server.